The `effort` key inside `output_config` sets how deeply Claude Opus 5.6, Claude Sonnet 5.6 and Claude Opus 5.5 think in the Claude API. Thinking is always on for these models, so effort is the control for depth. Left unset, it is `medium` on all three. Claude Opus 5 has a different default, `high`. This Python SDK request raises Claude Opus 5.6 above its default:

```python
response = client.messages.create(
    model="claude-opus-5-6",
    max_tokens=16000,
    output_config={"effort": "high"},
    messages=[{"role": "user", "content": "Find the flaw in this proof."}]
)
```